A small agency is building software for a chain of music schools. Students use a phone app written in React Native, and office staff use a desktop app written in Electron. The client wants Zoom meetings to open inside both apps, and the tech lead has to assign the work.

The `zoom-general` skill, part of the partner-built Zoom plugin in Anthropic's knowledge-work-plugins repository, has one use case per framework. React Native Meeting Embed puts meetings into iOS/Android React Native apps and needs `zoom-meeting-sdk-react-native` plus `zoom-oauth`. Electron Meeting Embed puts meetings into desktop Electron apps and needs `zoom-meeting-sdk-electron` plus `zoom-oauth`.

The Meeting SDK skill changes with the framework, while `zoom-oauth` appears in both pairings. The lead points the mobile developer to `use-cases/react-native-meeting-embed.md` and the desktop developer to `use-cases/electron-meeting-embed.md`.